**Which less obvious call patterns should a 1.x code review catch?**

*Reviewing a PR that upgrades the `anthropic` Python SDK from 0.x. The imports look fine, and I want to know what else to scan for.*

Three patterns deserve a search of their own:

1. `.parse(` calls that pass `stream=`, meaning `messages.parse(stream=...)`.
2. `compaction_control`, which marks client-side compaction in the tool runner.
3. `isinstance(` checks against `Stream` or `AsyncStream` that are aimed at message streams.

The first search is noisy. `urllib.parse` and a pydantic `.parse_obj` have nothing to do with the SDK and should be left alone. For the third, look at what object is being tested, since the checks of interest are those applied to message streams. Ask the PR author to account for every real hit.